Building blocks in place of numbers made a concept clear to a student with dyscalculia, which is a math learning disability. By the student's account, a teacher had spent a month trying to explain it, and this was the first time it made sense. The explanation came from RileyBot, a K-12 learning assistant that uses Claude, and Anthropic's case study gives the episode as an example of the assistant's personalized support.